When a user follows up in a new turn, an agent on the Claude API need not begin its reasoning from nothing. Models that keep earlier thinking blocks use the reasoning in them, which is why Anthropic recommends sending those blocks back even outside a tool loop, where doing so is required. Blocks should go back unchanged when switching model or platform, and the API drops, unbilled, any block the model can't read. For an agent that preserves reasoning across turns, see the inventory agent in Anthropic's "Build an agent that thinks across tool calls".